**PHP, .NET, Dart, Elixir, Perl and Linux packages in Claude Code cloud sessions**

A Flutter project needs pub.dev, an Elixir project needs hex.pm, and both are reachable from a Claude Code cloud session in a new environment. Sessions can likewise contact nuget.org for .NET, packagist.org for Composer, cpan.org and metacpan.org for Perl, cocoapods.org for iOS/macOS, swift.org, hackage.haskell.org, and the Linux hosts launchpad.net, `*.ubuntu.com` and `*.nixos.org`. The default allowed domains provide this access whenever **Allow package managers** is checked under **Limited**. For organizations under the unified HIPAA configuration, its rules are the place to look.